Tenants upload utility bills to a rent-splitting app, and Claude Sonnet 5 works out each roommate's share. The final answer has to be a strict JSON list of names and amounts. The developer turned reasoning off out of fear that it would be forced into the same rigid shape, and built a two-call workaround instead: one call to reason, one to format.

A single request can do both. Structured outputs on Claude 5.5 and earlier models, Claude Sonnet 5 among them, enforce the JSON schema through a compiled grammar, and the grammar's state resets between sections of the response. Thinking, the reasoning Claude does in its own section, therefore stays free of the schema. Claude Sonnet 5 can reason through prorated days in ordinary text, and the schema applies to the JSON answer of names and amounts.